Two days after an unlink failed with `503`, a script calls the same endpoint again, receives `200`, sees nothing listed as revoked, and marks the customer as done. That conclusion can be wrong. Past the first day, repeating the Claude API's `POST /v1/user_profiles/{id}/unlink` no longer revokes the leftovers of the connections that the failed call ended, so OAuth tokens or billing access can persist. An empty `revoked_connection_ids` in this case is no proof of cleanup. Revocation requests by stored `connection_id` on `auth.claude.com` work at any time. Linked billing is part of the Claude Platform OAuth beta.